An office manager who lives in spreadsheets finds GitHub repositories confusing. A friend told her that Anthropic's old course on prompts could be taken in a spreadsheet, and she wants to know if that is true.

According to its README, Anthropic's Prompt Engineering Interactive Tutorial also exists on Google Sheets, in a version that uses Anthropic's Claude for Sheets extension. The README of `anthropics/prompt-eng-interactive-tutorial` links to that spreadsheet and recommended it over the repository version, with the reason stated plainly: "We recommend using that version as it is more user friendly."

That recommendation comes from a tutorial that is now unmaintained. It was written for models that have been retired, and the repository will be archived on or after December 21, 2026. The same README directs readers to "Prompting best practices" and to Claude Academy at academy.claude.com.